**Quick one: Field monitor keeps its config and its prompt in separate files, right?**

No, they share one file. In the Field monitor quickstart for Claude Managed Agents, `agent.md` begins with YAML frontmatter, the block between two `---` lines, and that block holds the configuration under six keys: `name`, `description`, `model`, `mcp_servers`, `tools` and `metadata`. Everything below the closing `---` is Markdown, and that body holds the agent's instructions. This excerpt omits the last three keys and most of the prompt:

```markdown
---
name: Field monitor
description: Scans software blogs for a topic and writes a weekly what-changed brief.
model:
  id: claude-opus-5-6
  effort: low
---

You track a fast-moving technical field.
```

To change a setting, edit the frontmatter. To change what the agent is told to do, edit the body.